The inspection choice for a Claude Enterprise MCP tunnel sets which secrets a TLS-intercepting forward proxy can read. Under either choice, "Exempt the tunnel client" or "Inspect all connections," the proxy can read any setup token. Under "Inspect all connections," it can also read the connect token and your tunnel hostnames. Inspection never exposes MCP requests or responses, because a second TLS session between Anthropic and `mcp-proxy`, the stack's own proxy, carries them inside the inspected connection.